The ext-apps issue tracker, at https://github.com/modelcontextprotocol/ext-apps/issues, is where feedback on MCP Apps is filed. MCP Apps is the Model Context Protocol (MCP) extension for building interactive UI applications, and it is under active development. The tracker accepts two kinds of reports: problems that a developer encounters while using the extension, and ideas for improving it. Both are submitted the same way, by opening an issue in the `modelcontextprotocol/ext-apps` repository.